# How long things last and how fast they arrive on Claude Platform

Time enters a Claude API application in three separate ways: how long cached content lives, how long an instruction applies, and how quickly output comes back.

**Cached content.** Prompt caching saves processing time and cost when a request begins with a prefix that a recent request cached. "Recent" is defined by the cache lifetime. The default is 5 minutes, and every use of the cached content renews it without an additional charge, so a conversation with steady traffic keeps its cache alive. The other lifetime is 1 hour, bought with a higher cache write price. In a lengthening conversation, automatic caching moves the cache breakpoint for you: set `cache_control` once at the top level of the request, and the breakpoint sits on the last cacheable block and travels forward with the conversation.

**Instructions.** A mid-conversation system message adds a system instruction partway through a conversation. One variety, the turn-scoped system message, has a built-in end: the next user message. Once that message arrives, the instruction is still in the history, but nothing is rendered for it and no input tokens are charged for it.

**Output.** Two features exchange money and time in opposite directions. When results can wait, batch processing takes many Messages API requests as one asynchronous batch and charges half the standard price. When a person is watching the screen, fast mode produces up to 2.5 times more output tokens per second. Fast mode costs a premium and works only on supported models.